**Optimizing performance of Claude Code GitLab CI/CD**

Claude Code for GitLab CI/CD (currently in beta) has three recommended performance practices. Keep `CLAUDE.md`, the repository-root file of standards and rules that Claude reads during runs, focused and concise. Provide clear descriptions in issues and merge requests, which reduces the number of iterations. Cache npm and package installs in your runners where possible.